**A header format that suits four Claude platforms**

Code that sends multiple betas (experimental Claude features) to more than one cloud should join the names with commas on a single header line. The reason is Claude Models on Google Cloud (Google managed), where extra copies of the header are ignored and their betas do not take effect. The one-line form is also the way to send several betas to Claude Models on Google Cloud (Anthropic managed), Claude Platform on AWS and Claude in Microsoft Foundry, provided the platform accepts those betas. On all four, the header is the one the Claude API uses:

```http
anthropic-beta: feature1,feature2,feature3
```